**Q: Do I have to type the exact slash command to get the wrap-up in launch-your-agent?**

No. The description of the `wrap-up` skill in the anthropics/launch-your-agent repository lists several triggers. Besides the command itself,

```
/wrap-up
```

the skill is meant to be used when the founder says "wrap up", "close it out" or "where do things stand with my agent". It is also meant to run at the end of a `/launch-your-agent` build, the Claude Code flow that scopes and launches a Claude Managed Agent. Since the skill both closes out a build and revisits one, a later question about where things stand is an intended use.